**Q: Which read scopes do I need to list all my Zoom Contact Center flows and then export each one?**

You need two. According to the granular scopes reference in the Zoom plugin from Anthropic's knowledge-work-plugins repository, listing flows has its own OAuth scope, while exporting falls under the general flow read scope:

```
contact_center:read:list_flows:admin
contact_center:read:flow:admin
```

The second scope, `contact_center:read:flow:admin`, covers four endpoints: getting a flow, exporting a flow, listing a flow's entry points, and listing entry points. Both entry-point listings sit under the general scope, even though listing the flows themselves does not.